**Q: A colleague told me the Windsor.ai for CRM & Pipeline plugin for Claude only handles Google and Meta on the ad side. We spend a lot on LinkedIn and TikTok, so is it useless for us?**

Your colleague is mistaken. Windsor.ai for CRM & Pipeline works with five ad platforms: Meta Ads, Google Ads, TikTok Ads, LinkedIn Ads and Microsoft Ads. For analytics it works with GA4 (Google Analytics 4). On the CRM side it supports six systems: GoHighLevel, HubSpot, Salesforce, Pipedrive, Zoho CRM and ActiveCampaign. Both LinkedIn Ads and TikTok Ads are on that list of twelve supported services.